**Missing `org:admin` looks like a missing resource**

`org:admin` is the scope that the Anthropic Terraform provider's federation profile or login needs for service accounts, workspace service accounts and federation resources on the Claude API. Without it, the API answers "not found" for those resources rather than reporting a permission problem. Holding the scope isn't always enough: a login with `org:admin` gets the identical answer once its owner stops being an organization admin. API keys are treated differently and receive a clear refusal.